Claude for Manufacturing is an Anthropic plugin kept in the `claude-plugins-official` GitHub repository, under `plugins/claude-for-manufacturing`. It is a collection of skills for the work a plant runs on: quoting make-to-order jobs, writing nonconformances and 8Ds (structured problem-solving reports), diagnosing breakdowns and reporting the morning numbers. All of these skills rest on one dataset, which is joined from the systems and exports that the plant already has.